**Claude Desktop: deletions and check-ins while organizing**

When Claude organizes files in a Claude Desktop task, it asks before deleting anything that looks important. The user can reduce how often it needs to stop and ask by stating rules upfront. If certain file types are always junk, such as `.tmp` files or duplicate downloads, the user should say so at the start. The clearer those rules are, the more Claude can do without checking in.